The settings `audiences` and `inference.headers` help keep multiple self-hosted Claude Managed Agents deployments distinct in services that they have in common. For single sign-on, a deployment whose `audiences` entries appear in no other deployment's list refuses tokens meant for those other deployments. For a model gateway, which passes model calls on to a provider, `inference.headers` can carry a header such as `x-tenant-id`. Give that header a different value in each deployment so the gateway can tell them apart.